Placing Claude Code throughout the software development lifecycle (SDLC), starting at feature research and reaching CI/CD, is one goal for engineering teams. Two related goals are running Claude in parallel for what Anthropic calls "major productivity gains," and adopting the newest shipped features the way the Claude Code team itself does. All three are taught in the Claude Code webinar series from Anthropic.